A customer-owned storage bucket for Enterprise Frontier Safeguards (beta) sits in your own AWS account, so the people with broad permissions in that account can reach it. Anyone there who can create IAM roles, or who holds wide Amazon S3 and AWS KMS permissions, can read your Transcripts and Safety Case files. They can also delete files and cut off Anthropic's access. Keep this in mind when other teams work in the account or when it holds more than one bucket.